An avatar photo's lighting, grain and lo-fi authenticity are lost when `nano-banana-2` gets a compose-style prompt such as "Generate a creator-selfie scene...", since it renders a fresh AI-look image. Words like "photo-realistic", "studio quality" and "8K" also trigger regeneration. So, for a supplied avatar in an unchanged setting, the `quickdesign` skill has Claude edit instead: drop those words, skip scene details the reference already shows, and use verbs like `Edit @Image1: add ...`, `Take @Image1 as-is and only change ...` or `Keep every pixel of @Image1 except [region]`.